**`sub`, `email`, `audience`, `condition`: these look redundant to me. What is each one doing in a Claude API federation rule for Google Cloud?**

They check different things about the Google-signed identity token that a workload exchanges for a Claude API access token through Anthropic Workload Identity Federation:

- `claims.sub` pins the service account's stable numeric unique ID, matched in full. Never use `subject_prefix` for Google tokens.
- `claims.email` pins the account's readable address, so both the ID and the address must match.
- `audience` rejects tokens issued for other consumers, when set to the exact value requested from the metadata server.
- `condition`, on Google Kubernetes Engine (GKE) with `format=full` tokens, limits the rule to one project's nodes, as in `claims.google.compute_engine.project_id == "my-project"`.

Combine them to reach the narrowest scope your use case allows.